Sorting current Claude models by how they think gives two different splits. One split asks whether the model's self-directed thinking, called adaptive thinking, is marked always on: yes for Claude Opus 5.6, Claude Sonnet 5.6, and Claude Fable 5.2, but Claude Haiku 5.5 shares the unmarked adaptive listing of the legacy Claude Sonnet 5. The other split asks which level steers that thinking when a Claude API request names none. This default `effort` is `medium` everywhere in the current lineup except Claude Fable 5.2, where it is `high`.